In the design of an eval harness for Claude API applications, the term "conflation" names the main way the scaffolding goes wrong. The harness is the code around the model call. Conflation occurs whenever an artifact that did not come from the model is recorded in the same column as a genuine model result. Typical artifacts are an infrastructure error, a truncated response, a broken tool and a retry delay. Once they share a column with real results, the eval charges the model with something that belongs to the plumbing.